**Where Qualified Health's safety focus comes from**

Infrastructure to monitor, validate and govern AI performance in high-risk healthcare settings is central to Qualified Health's approach. Anthropic's case study traces that approach to its founder's earlier company, which worked on algorithm safety and trust in high-risk environments before an acquisition for autonomous vehicle applications. That founder is physician and computer scientist Justin Norden, MD, who started Qualified Health so that health systems could deploy AI safely and at scale in clinical and administrative operations.